**No thinking block when I force Claude to call a tool**

*I need Claude to call my search tool, so I force it through `tool_choice`. Thinking is on, but those responses jump straight to the tool call. How do I get the reasoning back?*

Forcing the call is what removes it. When `tool_choice` is set to `any` or names a specific tool, the response begins with the tool call, and no thinking block comes before it.

Change `tool_choice` to `auto` and move the requirement into your prompt by saying when the tool should be called. For example, write: "Call the search tool before answering any question about our product catalog." That allows thinking again, though with adaptive thinking Claude can still skip it on requests it can answer directly.